While discussing a bug on the issue tracker for Anthropic's Terraform provider, a DevOps consultant named Farida wants to paste a snippet of her own code purely as an illustration. She does not want it treated as something she has offered to the project.

The Anthropic Terraform project's Individual Contributor License Agreement (CLA) v2.2 defines "submitted" broadly. It means any form of electronic, verbal or written communication sent to Anthropic, PBC or its representatives. That includes, but is not limited to, mailing lists, source code control systems and issue tracking systems managed by or on behalf of Anthropic for discussing and improving the Work, meaning the products it owns or manages. The definition has one exclusion: communication conspicuously marked or otherwise designated in writing as "Not a Contribution." Farida puts that label conspicuously on her snippet.